A pull request workflow in Claude Managed Agents has the agent edit files in a mounted repository, push a branch with `git` through `bash`, and open the pull request with the GitHub MCP tool `create_pull_request`. An agent for such a job can carry built-in tools and GitHub MCP tools side by side. With the Python SDK, both go into one `tools` list on `client.beta.agents.create`. The GitHub side is `{"type": "mcp_toolset", "mcp_server_name": "github"}`, which refers to a server declared in `mcp_servers`. The built-in side is an entry with the type `agent_toolset_20260401`.